A supervising partner worries that when a database search comes back nearly empty, an assistant will quietly plug the hole from memory. The deposition-prep skill in Anthropic's claude-for-legal litigation-legal plugin has a rule called "No silent supplement." It applies when the configured legal research tool (Westlaw, CourtListener, Trellis, Descrybe or a firm platform) returns few or no results for the forum's deposition rules or for a cite needed for impeachment. Claude is to report what was found and stop, without filling the gap from web search or model knowledge unless it asks first. It offers four options: broaden the query, try a different research tool, search the web with results tagged `[web search — verify]` to be checked against a primary source, or leave the `[UNCERTAIN]` marker and stop. A lawyer decides whether to accept lower-confidence sources.